`/comp-analysis`, a skill in Anthropic's HR plugin, can work from a company's own compensation data. When the user uploads a CSV or pastes comp bands, the skill has Claude do three things with it: analyze placement, identify outliers and compare the data to the market. This is Option B, "Upload comp data", one of the skill's three input options alongside single-role analysis and equity modeling.